**Keeping pull requests small for a single reviewer**

At a ticketing company, one engineer reviews every pull request that a Claude Sonnet 5.5 coding agent opens. She has been deleting extra tests and docs by hand so that each diff holds only what the ticket requested.

Claude Sonnet 5.5 tends to add such supporting material unasked, and a system prompt paragraph limits it to the explicit request:

```text
When the work the user asked for is done and checked, stop and report. Don't add features, tests, files, docs, or refactors that weren't asked for. If you think one would help, mention it at the end instead of doing it.
```

The wording still lets the model suggest useful additions in its final report. At `xhigh` and `max` effort, two levels of the Claude API setting for how much the model thinks, this paragraph cuts down unrequested additions and makes changes smaller overall.